# Questions and Answers: Files Behind Claude Code Errors on Windows

**Why does PowerShell complain about `claude.ps1` when I type `claude`?**
That file is a launcher script that npm creates when Claude Code is installed through npm. PowerShell's execution policy can block such `.ps1` launchers, raising a `SecurityError` that says the file "cannot be loaded because running scripts is disabled on this system". The same error names `npm.ps1` when the blocked command is `npm`.

**Which folder is involved when the installer says a file is in use?**
It is `%USERPROFILE%\.claude\downloads`. The PowerShell installer reports `Failed to download binary: The process cannot access the file ... because it is being used by another process` when it can't write there. Typically a previous install attempt hasn't finished, or antivirus software is scanning a partly downloaded binary.

**Claude Code just updated and now won't launch. What should I check first?**
See whether `%USERPROFILE%\.local\bin\claude.exe` exists. With the file in place, `'claude' is not recognized` points you to verifying PATH, while `Couldn't start C:\Users\you\.local\bin\claude.exe` comes with a fix in its message that you should follow. A missing file needs restoring from its backup.

**What is the `claude.exe.old.` file with digits after it?**
It is a backup of the executable, and the digits are a numeric timestamp. If an update can neither move the new version into place nor restore the old one, the directory holds this backup and no `claude.exe`.

**Can that backup be missing too?**
Versions of Claude Code before v2.1.281 could delete it while `claude.exe` was still absent.